Suppose setup halts midway through replacing a Claude Enterprise MCP tunnel's certificate authority (CA) because the tunnel already has two certificates, which is its limit. Restarting the whole procedure is the wrong response. Free up room for one more CA, keep using the fingerprint you recorded for the old CA, and continue from the step named **Run setup**.